**My plugin bundles an MCP server. Quickest way to tell if it's up?**

Run `/mcp` in your Claude Code session. It shows the status of the server, and a healthy one is listed as connected.

If your plugin's server isn't listed as connected, treat it as a case of an MCP server that doesn't start, which Claude Code's plugin troubleshooting covers under that heading. A plugin's MCP server definitions go in `.mcp.json` at the plugin root, which is the plugin's own directory. A file saved at `~/.claude/.mcp.json` doesn't load, and components placed inside `.claude-plugin/` don't load either.